**`systemPrompt` is not the tool for mid-session changes**

`systemPrompt` in the TypeScript Claude Agent SDK (`system_prompt` in Python) sets Claude's initial instructions, and by default Claude Code records it on a session's first request and reuses the record until compaction. When instructions must change while the session is running, for example because the user switched the agent to a read-only mode or edited its configuration in the app, send the new instructions in the conversation instead. They can go in the next user message, or a hook can supply them.